**What does the Anthropic-managed Claude offering on Google Cloud actually cover, and who do I ask about gaps?**

Claude Models on Google Cloud (Anthropic managed) is the Claude API, run by Anthropic and reached through your Google Cloud project. Its features fall into four areas: Messages API features (model capabilities, tools, context management, files and skills), Claude Managed Agents (agents, sessions, sandboxes and scheduled deployments), Claude Code, and administration and compliance (workspaces, user profiles, reporting and compliance APIs, encryption keys and data handling options).

Anthropic also publishes a list of unsupported features for this offering. When something you need appears in neither the supported nor the unsupported lists, ask your Anthropic account representative whether it's available. Model support is a separate question: open the feature's own documentation page and read the part headed **Availability**.